# Worked example: one full disk, two Claude Code failures

Priya is refactoring a service with Claude Code on Linux when her disk fills up. A line appears under the input box:

```text
Transcript writes are failing (disk full — ENOSPC) · recent messages may not be saved for resume
```

The warning came on the very first failed write. Claude Code warns immediately for conditions that won't clear by themselves: a full disk, an exceeded quota, a read-only filesystem, a path over the filesystem's length limit, or a permission error on macOS and Linux. Most other errors, including permission errors on Windows, produce the warning only after repeated failures spanning at least a minute.

Priya ignores it and runs `/branch` to try a second approach. A fork receives copies of the original session's `/rewind` backups, as it would with `--fork-session`, but with no free space one backup can't be copied and is missing from the fork.

She then reads the error code. `ENOSPC` means freeing disk space; `EDQUOT` would have meant raising or clearing a quota, and `EACCES`, `EPERM`, or `EROFS` would have meant restoring write access to the transcript location. She deletes old build output, and the warning disappears without further action at the next successful write. The messages she sent while it was showing may still be absent when she resumes later.

An hour on, she rewinds the fork to a checkpoint that needs the uncopied backup:

```text
Failed to restore the code:
No files were restored: 1 file failed (backup missing, or the file could not be updated)
```

The restore failed on one file and restored none. Since the backup is missing, she restores the files from version control.